An empty `compaction` block signals that no summary exists. It can arrive in the Claude Messages API when beta threshold compaction (`compact_20260112`, header `compact-2026-01-12`) runs with `pause_after_compaction` on, because the pause happens even if the API wrote no summary or safeguards blocked it. The application must keep its original messages when it continues. The empty `content` field, spelled `Content` in the C# and Go SDKs, looks like this:

| Format or SDK | Empty value |
| --- | --- |
| JSON | `null` |
| Python | `None` |
| Ruby | `nil` |
| Java | `Optional.empty()` |
| Go | `""` |